**Conformance Test Client and Example Server in SEP-1730**

The Conformance Test Client is the testing component in the simplified conformance testing of SEP-1730, the Model Context Protocol (MCP) SDK tiering proposal created 2025-10-29. It holds the test cases and runs them against an Example Server, which each SDK provides and which resembles the Everything Server. Sample test cases given in the proposal were executing a "hello world" tool, getting a prompt, getting a completion, getting a resource template and receiving notifications. That list was offered as examples of what the client would test.